`TelemetryDestinationWorkspacesParams` is the request-side type for workspace coverage in the Claude API's Telemetry Destinations endpoints. A create or update request uses it to set which of the organization's workspaces a telemetry destination (a registered OpenTelemetry destination) covers. It takes one of three forms:

```
TelemetryDestinationWorkspacesParams =
  TelemetryDestinationWorkspacesAllParams
  or TelemetryDestinationWorkspacesIncludeParams
  or TelemetryDestinationWorkspacesExcludeParams
```